**Why a direct message with @Claude can't use a federated connection**

In Claude Tag, a direct message with `@Claude` can't use a gateway, AWS role, Google Cloud identity, or authorization server connected through Federated agent access, and there is no setting to change that. The token has to name an agent identity, and a personal session like this one has none because it runs under the individual's own account. The organization's agent identity is present where Claude acts under it, for example in a Slack channel, and that kind of session is called an agent session.